The records-retention example text in the template of Anthropic's clinical-trial-protocol skill is offered as a guide to customize. It says study documents should be retained for a minimum of 2 years after the last approval of a marketing application in an International Conference on Harmonisation (ICH) region and until there are no pending or contemplated marketing applications in an ICH region, or until at least 2 years have elapsed since the formal discontinuation of clinical development of the study intervention. Documents should be kept longer if local regulations require it.